**Where on the Anthropic client does the tool runner live? We have one Python service and one TypeScript service.**

Look under `beta.messages`. The tool runner, a beta helper that executes your tools when Claude calls them, is `client.beta.messages.tool_runner(...)` in the Python SDK and `client.beta.messages.toolRunner({...})` in the TypeScript SDK. Each takes `model`, `max_tokens`, `tools` and `messages`. Tools built with the SDK helpers go straight into `tools`.

With `get_weather` decorated by `@beta_tool` in Python:

```python
runner = client.beta.messages.tool_runner(
    model="claude-opus-5-6",
    max_tokens=1024,
    tools=[get_weather],
    messages=[{"role": "user", "content": "Weather in Paris?"}],
)
```

With `getWeatherTool` created by `betaZodTool()` in TypeScript:

```typescript
const finalMessage = await client.beta.messages.toolRunner({
  model: "claude-opus-5-6",
  max_tokens: 1024,
  tools: [getWeatherTool],
  messages: [{ role: "user", content: "Weather in Paris?" }]
});
```